**How to pick up a large, older session in Claude Code**

These steps assume Claude Code 2.1.117 (April 22, 2026) or later, which `claude --version` confirms.

1. **Reopen the conversation with `/resume`.** Release 2.1.116 (April 20, 2026) sped this command up on large sessions, by as much as 67% on sessions of 40MB or more.

2. **Decide whether to summarize.** Release 2.1.117 gave `/resume` the behavior that the `--resume` flag already had: for a stale, large session, it offered a summary before re-reading the conversation.

3. **Confirm the model.** Read the startup header, which from 2.1.117 indicated when the active model came from a project pin or a managed-settings pin. A selection made in `/model` persisted across restarts from that release on, even where the project pinned another model.

4. **Account for cleaned-up files.** The `cleanupPeriodDays` setting drives a retention sweep, and 2.1.117 extended it to `~/.claude/tasks/`, `~/.claude/shell-snapshots/`, and `~/.claude/backups/`. Older contents of those three directories fall under the sweep.

5. **Smooth out scrolling through the long transcript.** In a VS Code, Cursor, or Windsurf terminal, run `/terminal-setup`. As of 2.1.116 it configured the editor's scroll sensitivity, which made fullscreen scrolling smoother.

6. **Adjust settings or run diagnostics as needed.** Release 2.1.116 let `/config` search match the values of options, so "vim" led to the Editor mode setting. It also let `/doctor` open in the middle of a response, with no wait for the turn to finish.